A customer support lead has never written instructions for Claude and has been asked to learn. She wants to know what the opening stretch of her course will cover before she books time for it.

She is taking the Bedrock Edition of Anthropic's Prompt Engineering Interactive Tutorial, from the anthropics/courses GitHub repository. Its table of contents groups chapters into Beginner, Intermediate and Advanced levels, and the Beginner level holds three of them:

- Chapter 1: Basic Prompt Structure
- Chapter 2: Being Clear and Direct
- Chapter 3: Assigning Roles

Each of the three consists of a lesson and a set of exercises. Since the course is meant to be followed in chapter order, she starts with Basic Prompt Structure, moves to Being Clear and Direct, and completes the Beginner level with Assigning Roles.